Signed-in users, API keys, identity providers and Anthropic's own systems can all perform activities recorded in the Claude Compliance API Activity Feed, and each is described by different fields. Code therefore has to read a discriminator before reading anything else about the performer. That discriminator is `actor.type`, within the `actor` union. Its documented values are `scim_directory_sync_actor`, `system_actor`, `anthropic_actor`, `unauthenticated_user_actor`, `admin_api_key_actor`, `api_actor` and `user_actor`.